Adjusting the device settings of the local user's own camera, as opposed to steering a remote participant's camera, has a dedicated Zoom Meeting SDK helper that exists only on Windows. The Zoom plugin's advanced video guide does not list its methods, warning instead that they vary with the SDK version, so developers should consult the headers. Code reaches it through the video controller's `GetMyCameraController()` under a `WIN32` guard, and the returned type is `ICameraController`.

```cpp
#if defined(WIN32)
// videoCtrl is an IMeetingVideoController*
ICameraController* cameraCtrl = videoCtrl->GetMyCameraController();
if (!cameraCtrl) return;
#endif
```